Every new developer at a game studio follows a wiki page to type in the details of the same three build servers, and typos are common. The team's administrator would like those servers to appear already listed when someone picks where a coding session runs.

The studio runs Claude Desktop as a third-party (3P) deployment, so she can use `sshConfigs`, a beta setting added in Claude Desktop v4.23118.0 (2026-11-05). It defines SSH connections that are offered to everyone in Code's environment menu. Offering a connection doesn't exempt it from the allow list: every connection is still checked against `sshHostAllowlist`. She therefore needs the three servers to pass that check as well as appear in `sshConfigs`.